Managing capacity and keeping access fair for all users are the reasons Anthropic reserves the ability to restrict usage further, even for Claude Ultra subscribers. Such discretionary restrictions can take the form of weekly caps, monthly caps, or limits on particular models and features. They come on top of Ultra's regular weekly limits, and service without interruption is not guaranteed.